Loading time separates the building blocks that extend Claude. "Always available" is the entry for the Model Context Protocol (MCP), and "Always in project" is the entry for Projects. "When invoked" applies to subagents, "Each turn" applies to prompts, and "Dynamically, as needed" applies to Skills. All five entries come from the row labeled "When it loads" in the comparison table of Anthropic's guide "Skills explained."